**The internet startup check: two addresses, three ports**

The internet startup check of self-hosted Claude Managed Agents on Kubernetes runs when `egress.mode` is `closed` or `gateway`. Before starting, the sandbox attempts TCP connections on ports 53, 80, and 443 to one address per IP version:

* IPv4: `1.1.1.1`
* IPv6: `2606:4700:4700::1111`

All of these attempts should be blocked. If one connects, the sandbox doesn't start. Your network plugin therefore has to enforce network policies for the IP version of each address, and that includes IPv6.